**Worked example: a weekly revenue report in Claude Cowork**

Consider an analyst who owes her team a revenue brief every Friday. Anthropic's guide to deploying Claude across an organization points her to Claude Cowork, its desktop product for knowledge work, because what she needs is a deliverable and not an answer. Cowork is meant for research, analysis and finished documents, decks or spreadsheets drawn from many sources, and it offers folder access, enterprise connectors, the browser, skills, scheduled tasks and plugins.

**Getting the data.** The metrics arrive through connectors, which are two-way integrations built on MCP (Model Context Protocol, a universal standard for connecting AI applications to external data and tools). They let Claude read from and write to systems including Salesforce, Slack, BigQuery, Docusign, Jira and Google Workspace. Existing permissions still apply, so Claude can see only what the analyst herself can see.

**Running it weekly.** She sets the report up as a scheduled Friday-morning task that pulls metrics from the connected tools and drops a formatted brief into a shared folder.

**Presenting it.** When she needs slides as well, Claude can work across Excel and PowerPoint and carry context between them. The analysis and the deck that presents it are produced in a single session.

**What to expect.** The guide claims that Cowork's output is finished work that needs no further pass, for example a financial model whose formulas tie or a competitive teardown with cited sources. It attributes the reliability of numbers and names to Cowork drawing directly on systems of record such as Google Drive, Excel, PowerPoint, Slack and Teams.